**Same agent, same session code: it works in one environment and returns 400 in our `limited` one. The agent has an MCP server. What is Claude Managed Agents checking?**

With a `limited` environment, Claude Managed Agents (beta) compares the host of each MCP server that the agent declares against the environment's `allowed_hosts`. A missing host makes session creation fail with a 400 error.

There are two fixes. Add the server's host to `allowed_hosts` (`allowedHosts` in Java and PHP, `AllowedHosts` in C# and Go). For the GitHub MCP server at `https://api.githubcopilot.com/mcp/`, the host is `api.githubcopilot.com`. Alternatively, set `allow_mcp_servers` to `true` in the environment's networking, which switches the check off. That setting is `allowMcpServers` in Java, `allowMCPServers` in PHP, `AllowMcpServers` in C# and `AllowMCPServers` in Go.